A craft brewery's staff ask Claude about tank schedules through servers in two clusters. One cluster has moved to a freshly signed certificate and the other hasn't. The developer wants to retire the old signer tonight and finish the second cluster tomorrow.

That order would break the second cluster. On a Claude Enterprise MCP tunnel, revoking a certificate authority (CA) takes effect immediately. Requests fail on any install that still uses the revoked CA, and they keep failing until an Owner adds that CA again or you replace it. An Owner here means an Owner or Primary Owner of the organization.

Leave the old CA active overnight. Move the second cluster to the new certificate, wait until each install serves it, and test the tunnel with a tool call. Ask an Owner to revoke the old CA only after that test passes.